**Mixed fleet of Windows, Mac and Linux. Can one MCP server entry in Claude Desktop on 3P carry different settings per OS, and do they add to the base ones?**

One entry can, through the `platformOverrides` object in `managedMcpServers`. Its children are `win32` for Windows, `darwin` for macOS and `linux`. On the matching system, each setting there replaces the entry's own, and anything left out keeps the entry's value.

They don't add up: lists and maps are replaced, not merged, so an overriding `args` must be complete.

```json
"platformOverrides": {
  "darwin": { "args": ["--mode", "mac"] }
}
```

A mistake under any operating system drops the server on all of them. Older app versions ignore `platformOverrides` and use the entry's own values.